Ten minutes before a leadership meeting, Aisha, chief of staff and Claude Enterprise admin at a nonprofit hospital network, hears a remark that some departments have suddenly started using Claude far more. She wants to walk in with a chart, and she has no time to assemble one herself.

Claude Enterprise analytics accept questions in plain language. Aisha types her question as she would say it aloud, asking which teams doubled their usage this month, and gets charts in response. Those charts can be exported, so she saves one and places it in the meeting deck. Anthropic added plain-language questions for Claude Enterprise together with usage and cost by group and user, Claude Code value and usage tabs, and spend alerts.